Per-example context is everything that accompanies the user message in a request to a Claude flow, a flow being one feature or use-case of the app. It can consist of attached files or images such as a PDF, user metadata or a profile, summarized memory of earlier conversations, or a conversation prefix. When building an eval, each case must include whichever of these items the flow's entry point (the function, endpoint or script handling the request) requires.